**What values do I need to handle for `action` on project tag key updates?**

*Writing a switch statement for Compliance API events and I want every case covered.*

The `claude_project_tag_key_updated` activity from `GET /v1/compliance/activities` records a change to a tag key for Claude projects (a key such as a cost code). Its `action` field says what changed and takes one of seven values:

- `archived`
- `unarchived`
- `prompt_on_new_projects_updated`
- `allow_on_chats_and_sessions_updated`
- `require_on_chats_and_sessions_updated`
- `allowed_values_changed`
- `unspecified`

The affected key is named in `claude_project_tag_key_id`. Adding or archiving individual values on a key's list is a different event, `claude_project_tag_key_values_updated`, so those edits need their own handler.